# The retry step in MCP Multi Round-Trip Requests

SEP-2322, Multi Round-Trip Requests, is a Standards Track proposal for the Model Context Protocol (MCP), created 2026-02-03. It has Final status and records the design as accepted; the current MCP specification and its changelog hold the authoritative requirements. It replaces the earlier way of sending server-initiated requests, which is a breaking change.

An ephemeral tool accumulates no state on the server. When a call to such a tool lacks something the server needs, the server can ask for it instead of failing. It returns `"resultType": "input_required"` with an `inputRequests` entry whose `method` is `elicitation/create` and whose `params` carry a `message` and a `requestedSchema`. That response ends the original request.

Suppose a `get_weather` call with id 2 drew an entry named `github_login`, asking for a string `name`, along with `"requestState": "foo"`. The client sends the call again under a fresh JSON-RPC id, repeating the tool `name` and `arguments`:

```json
{
  "jsonrpc": "2.0",
  "id": 3,
  "method": "tools/call",
  "params": {
    "name": "get_weather",
    "arguments": { "location": "New York" },
    "inputResponses": {
      "github_login": {
        "action": "accept",
        "content": { "name": "octocat" }
      }
    },
    "requestState": "foo"
  }
}
```

Two fields are new, and both sit inside `params`. `inputResponses` answers the server under the same key, `github_login`, with `"action": "accept"` and `content` shaped to the requested schema. `requestState` is the server's string, echoed back.

Having what it needs, the server finishes the call. The result bears the retry's id, 3, and is marked complete:

```json
{
  "jsonrpc": "2.0",
  "id": 3,
  "result": {
    "resultType": "complete",
    "content": [
      {
        "type": "text",
        "text": "Current weather in New York:\nTemperature: 72°F\nConditions: Partly cloudy"
      }
    ],
    "isError": false
  }
}
```